For two weeks, a developer on a meal-kit subscription agent has been rewording instructions, hoping tighter phrasing will shrink the cost of each conversation. The agent behaves differently after each edit, but the bill hardly moves.

Anthropic saw this in its first tau2-bench retail search with the Claude API skill's `hillclimb` command, which tests effort, model and prompt changes one at a time. The savings came from lowering effort to `low` on Claude Opus 5 and then moving to Claude Sonnet 5 at `low`. Prompt edits altered behavior without any lasting gain. One edit had the agent look up orders after login instead of asking for an order ID, and the turn it freed simply became another lookup turn. On that cached workload, cost per task depended on how many turns ran and on the cached prefix re-read each turn. She should test effort and model next.